A chief of staff is planning AI training for a company with both software developers and office teams. Nearly everyone already types questions into a chat window, and she needs to know where each group should go next. Anthropic's Claude Cowork maturity model, in the guide "Deploying Claude across your organization," divides it this way. Chat is everyone's Level 0. Claude Cowork is where Levels 1 through 4 happen for knowledge work, and Code is where the same progression happens for engineering. As described for Cowork, those levels are building something, turning a task into a skill, bundling and scheduling skills, and creating a plugin for every department. She can therefore start both groups from the same chat baseline, then point the knowledge workers to Claude Cowork and the engineers to Code.